`/claim-chart` is a skill in the litigation-legal plugin, which Anthropic publishes in its GitHub repository anthropics/claude-for-legal. It builds or reviews an element chart, a table that breaks a legal claim into its elements and maps each one against supporting material. The chart is either a patent claim chart, for infringement, invalidity or review, or a civil element chart for any cause of action or defense. Every cell is pin-cited, meaning it points to a specific place in the underlying material, and gap detection is the priority output.